**Path suffixes on `web_search` domains**

A path suffix is a path written after the hostname in a `web_search` domain list entry, such as `example.com/blog`. Claude Managed Agents (beta header `managed-agents-2026-04-01`) accepts it for `web_search` provided the path has no spaces, `?`, `#`, or any of `$ , | ^ !`. Plain hostnames remain the better choice, since the search provider matches path suffixes as URL patterns rather than as strict host rules. A Python config entry with a suffix:

```python
{"name": "web_search", "allowed_domains": ["example.com/blog"]}
```